**I ran plugin evals on this same machine with git 2.30 a while back and never saw a complaint. Doesn't that mean my old git was fine?**

No, it means nothing was checking. Before Claude Code v2.1.283, `claude plugin eval` didn't look at the git version. On a git older than 2.31, the suite went ahead with the repository's git hooks, credential helpers and similar programs left on. Claude Code disables those programs through environment configuration that git understands only from 2.31, so your 2.30 ignored it.

From v2.1.283, the command stops before any case and exits 1 with an "is too old for claude plugin eval" message. See what you have, then install git 2.31 or later:

```bash
git --version
claude --version
```